SSH remote sessions and WSL sessions are both restricted for Code in Claude Desktop on Claude for Government, where Code sessions run on the local workstation by default. SSH remote sessions stay off unless the agency allows specific hosts in Claude Code's managed settings on the device. Code sessions inside a Windows Subsystem for Linux (WSL) distribution are off by default on Windows devices set up through device management.